**Q: We have one MCP tunnel running in Claude Enterprise and want a second deployment. Does that mean a second tunnel?**

An existing tunnel can have more than one install, so the Owner doesn't need to create another. For an additional install, the Owner opens the current tunnel's page in claude.ai in place of the **Create tunnel** step, then creates a new connect token (the credential a tunnel client connects with) and names it for that install.

Check first whether you need a full install. If you only want one more host next to a Docker Compose install that's already running, follow the Add a host procedure rather than the full setup. That procedure copies the files from the first host.